**Adaptive or a fixed token count for reasoning on Sonnet 4.6 and up?**

*Our team is standardizing request bodies across Claude Sonnet 4.6, Claude Opus 4.8 and Claude Fable 5.2. Is there one extended thinking setting that suits all three on the Claude API?*

There is: adaptive thinking. It is the recommended extended thinking mode for Claude Fable and Mythos 5, 5.1 and 5.2, for Claude Opus 4.6 and later, and for Claude Sonnet 4.6 and later, so all three of your models are covered. Add this field to the Messages API request body:

```json
"thinking": {"type": "adaptive"}
```

Leave out the fixed-count parameter, `budget_tokens`. It is deprecated on Sonnet 4.6 and returns a 400 on Opus 4.8 and Fable 5.2. Only models older than Opus 4.6 and Sonnet 4.6 use `"type": "enabled"` with a budget.